**Q: Cowork on phone or in the browser. Which plans?**

On the web and in Claude Mobile, Claude Cowork is offered on Pro, Max, Ultra, and Team plans. Team access on web and mobile is in beta. Enterprise plans work differently: members get Cowork on web and mobile only after an owner of the organization enables it. An Enterprise user who can't find Cowork in the web app or on a phone should therefore ask an owner whether it has been enabled for the organization.